**To build few-shot examples for my Claude eval prompt, I pasted in several rows from the golden set. Any downside?**

That is a common cause of label leakage, which happens when the expected answer appears somewhere the model can see it. Few-shot setups assembled by copy-pasting from the golden set (your cases with their reference answers) often have this flaw, because the model is shown answers it is then scored on. Rewording the rows may not fix it, since a near-paraphrase of the answer counts as leakage as well.

Few-shot examples are one of five places to inspect. The others are the prompt, the system message, tool descriptions, and any file the agent can read. Search all of them for each case's expected answer.